**Do I really have to flip every capability toggle one by one for our power-user role?**

No. On Claude Enterprise plans, a custom role (a set of permissions that decides which features members can access) can receive capabilities in bulk. While creating or editing the role in Organization settings > Roles, open the Capabilities tab and pick an option for Capability access. "All capabilities" gives the role everything, and that includes capabilities still in beta or research preview. "All generally available" gives the role every capability that has reached general availability. A feature still has to be enabled at the organization level before any custom role can grant it, and custom roles affect only members whose role is set to "Custom."